The founder of a recipe-scaling app compares the length of Claude's answers with the invoice and finds more output billed than the short replies explain. The app never displays any reasoning, so he assumed there was none to pay for.

Thinking accounts for such a gap. It is the reasoning Claude does before answering, and in the Claude Messages API its text is left out of the response by default. Hidden or visible, every token of thinking is charged as an output token.

Keeping the text hidden therefore saves nothing. A request with `"display": "summarized"` in the `thinking` parameter, which returns a readable summary, costs the same as one without it. To pay less for routine conversions, he can lower effort, the setting that controls how readily and how deeply Claude thinks.